If an unanswered research task counts as a failure, the ranking among Claude models in Anthropic's November 3, 2026, test flattens out. Claude Fable 5.1 at `high` effort scored 57.0%, just 0.2 points over the 56.8% of Claude Sonnet 5.5 at `high`. Claude Opus 5.5 at `medium` dropped to 54.6%, 2.2 points under Sonnet 5.5. Neither difference has a 95% interval that excludes zero. Fable 5.1 scored 54.7% at `low` and 56.6% at `medium`. These numbers come from scoring all 50 DeepResearch Bench II tasks with refused or stopped attempts set to 0.